**A morning line for each service**

Teams that want a brief daily readout of their dashboards in Slack can ask Claude to check them at a fixed hour and report one line for every service. The message to paste names both the time and the contents of the post:

```text
every morning at 7, check the dashboards and post one line per service
```

This is Claude Tag's starter prompt for watching monitors on a schedule.